**Imports and model ID for the Python chief of staff agent example?**

The Claude Cookbook tutorial "The chief of staff agent" (September 12, 2025) pulls two classes from the Python Claude Agent SDK and defines the model once as a constant:

```python
from claude_agent_sdk import ClaudeAgentOptions, ClaudeSDKClient

MODEL = "claude-opus-5-5"
```

`ClaudeSDKClient` is the client that runs the agent, and `ClaudeAgentOptions` carries its configuration, including the model, which is passed as `model=MODEL`. The ID `claude-opus-5-5` selects Opus 5.5. The tutorial picked that model for its superior planning and reasoning capabilities and uses it throughout the notebook.